**When Anthropic says a one-line answer used 39% fewer output tokens on Claude Sonnet 5, that's comparing just the visible text, right?**

The counts cover more than the visible answer, because thinking tokens are counted in output tokens. In that August 2026 test, a 20-issue triage job run under different final-answer instructions, the requests carried no thinking setting. Thinking stayed at Claude Sonnet 5's default, and about half of the responses included it.

So the 39% reduction from the two-line to the one-line format compares totals that contain thinking as well as the final answer. Keep that in mind when estimating your own Claude Sonnet 5 costs: leaving the thinking setting out of a request doesn't mean the output count is thinking-free.